Stopping members of a Claude organization from uploading plugin files means switching off User-created skills, found in Organization settings > Plugins & skills under the "Policy" tab. The marketplace allow and block lists, `strictKnownMarketplaces` and `blockedMarketplaces`, won't do it, since uploads aren't screened against them. Those lists also aren't retroactive: a marketplace that was already added beforehand remains in place until a person removes it.